**I run the OpenTelemetry dashboards for our Claude Code usage and want to break down spend by which skill or MCP server was involved. Can the cost metrics carry the actual names?**

They can, with tool-detail logging turned on. Claude Code 2.1.273 (September 15, 2026) changed the `OTEL_LOG_TOOL_DETAILS=1` environment setting so that it also included real names on cost and token metrics. Four kinds of names were covered: agent, skill, plugin and MCP (Model Context Protocol) server.

```bash
OTEL_LOG_TOOL_DETAILS=1 claude
```

The variable already existed, and this release widened what it exported. A team that had it set before upgrading therefore got those real names on its cost and token metrics from 2.1.273 with no further configuration.